Sofia spent an hour searching her Anthropic client library for a method that starts a saved Claude Code job. Meanwhile her finance lead asked which bill those runs would appear on.

Both questions concern the Claude Code routine fire endpoint, which starts a run of a routine (a saved configuration in Claude Code on the web). It belongs to the Claude Code product surface and differs from the Claude Platform APIs:

| Aspect | Routine fire endpoint | Claude Platform APIs |
| --- | --- | --- |
| SDK support | None | All client SDKs |
| Billing | Claude Code subscription usage on claude.ai | Claude Platform usage |
| Paths | `/v1/claude_code/...` | `/v1/...` |
| Stability | Experimental | Stable or standard beta |

No SDK method exists for Sofia to find, so she sends a plain HTTP POST. She tells finance that the runs count as Claude Code subscription usage on claude.ai.